**Creating, changing or troubleshooting an Apify Actor**

A developer may be starting a new Actor (a serverless cloud program on Apify), modifying one that already exists, or troubleshooting one. All three situations are covered by the same skill in the Apify plugin from the Claude marketplace, whose scope spans development, debugging and deployment of Actors. That skill is `apify-actor-development`.